**Correcting Claude Tag, and channel memory**

Claude Tag revises its answer about a deal or account when someone corrects a detail in the thread. If it gets a person's role wrong, such as Jordan's role on the account, a teammate can reply with the right information and Claude updates the answer. Where the same error could come up again, ask Claude to remember the correction for the channel. That request uses channel memory, the feature that holds what Claude remembers for a channel.